Sorting reader comments by mood is easy work, and the developer at a regional newspaper wants to tell Claude so. He has been adding "don't overthink this" to each prompt in his nightly bulk job and wonders whether a real setting exists for queued requests.

It does. A request inside a Message Batch, the asynchronous group of Messages API requests, can set an effort level through `output_config`. In the Anthropic Python SDK it goes inside each request's `MessageCreateParamsNonStreaming`. Anthropic's own batch sentiment example pairs Claude Haiku 5.5 with low effort:

```python
Request(
    custom_id="comment-0",
    params=MessageCreateParamsNonStreaming(
        model="claude-haiku-5-5",
        max_tokens=1024,
        output_config={"effort": "low"},
        messages=[{"role": "user",
                   "content": f"Classify as positive/negative/neutral (one word): {text}"}]
    )
)
```

`max_tokens` stays at 1024 because Claude Haiku 5.5 thinks by default and thinking counts toward that limit.